**Reference card: terms used when repairing preserved thinking**

These entries apply to Claude API harnesses on Claude Fable 5.2, Claude Mythos 5.2, Claude Fable 5.1, Claude Mythos 5.1, Opus 5.5+, Sonnet 5.5+ and Claude Haiku 5.5.

**Preserved thinking.** Each `thinking` block's `signature` records the `system` prompt, `tools` and messages before it. The API requires a match when the transcript returns.

**Head and tail.** The head is what has already been sent, and the tail is the end of the conversation. The transcript is treated as the source of truth: information the model needs later is appended at the tail, and the head is never rewritten.

**First-break pair.** The two requests at which a conversation's history first stops matching.

**Pair diff.** The output of `prefix_diff.py` on that pair, and the first measurement taken after any fix.

**Probe.** A script that replays conversations and produces a per-conversation summary, including the first-break pattern and `distinct_dropped_blocks`. It is the second measurement, taken only once the first-break pair is clean.

**Turns of reasoning lost.** The ranking measure for causes. It is the sum of `distinct_dropped_blocks` over every conversation whose first-break diagnosis carried the cause's pattern. The cause with the largest sum is worked first.

**Slice.** The set of test conversations. A probe re-run uses the same slice as before, so that results are comparable.

**Previous kept state.** The baseline for a probe re-run. Two figures are compared with it: the share of conversations that break, and the turn of the first break.

**Quality eval.** The last measurement. It is re-run when one exists and the change is among the kinds that affect behavior.